**Running a Claude Code hook command without a shell**

Hook authors who wanted to stop worrying about quotes around path placeholders got an option in Claude Code 2.1.139, dated May 11, 2026. The release let a hook launch its command directly instead of through a shell, which removed any need to quote those placeholders. This style was called exec form, and the field that enabled it was `args: string[]`.